A library's PHP reference chatbot should record every failed Claude response in one central hook. The developer wrapped the forwarding call in `try`/`catch`, yet the catch block stays silent when the API answers with 429 or 500.

The hook is middleware in the Anthropic PHP SDK, code that runs around each HTTP request and forwards it with the `$next` closure. `$next` hands back a response whatever the HTTP status is. The SDK's typed exceptions are thrown later, once the entire middleware chain has returned. An error status therefore has to be checked on the response:

```php
$watch = function ($request, \Closure $next) {
    $response = $next($request);
    if ($response->getStatusCode() >= 400) {
        error_log('Claude API status ' . $response->getStatusCode());
    }
    return $response;
};

$client = new Client(requestOptions: ['middleware' => [$watch]]);
```

This ordering also lets middleware swap a 4xx or 5xx response for a different one.